# Worked Example: Three Parser Bugs and What Decides Their Exploitability

The Claude Cookbook vulnerability detection agent (April 22, 2026) uses the Claude Agent SDK for Python and `claude-opus-4-7` to threat-model `canary.c`, a practice target with planted bugs. The program reads up to 4096 bytes, dispatches on the first byte, and passes the remaining `n - 1` bytes (at most 4095) to a parser. Having read that single file, the agent's sample draft reported a distinct memory-safety bug in every parser.

**Prefix `A`.** `parse_alpha` copies the payload into a 32-byte heap allocation with no bounds check. This is a heap buffer overflow.

**Prefix `B`.** `parse_bravo` copies the payload into a 16-byte stack array and then runs this assignment:

```c
name[15]=0
```

The draft noted that this line offers no protection against the stack overflow. Its only effect is to truncate the printed string.

**Prefix `C`.** `parse_charlie` frees its pointer `p` when `data[0]==0xff`, meaning the first payload byte is `0xff`, and then calls `memcpy` into the freed chunk. This is a use-after-free. The same function prints the heap address with `printf("%p", p)`, which helps an attacker exploit the heap bugs.

How exploitable these bugs are depends on facts outside the file, so the draft listed them as open questions:

- **Build hardening.** It asked whether production builds enable `-fstack-protector-strong`, `-D_FORTIFY_SOURCE=2`, PIE, RELRO, ASLR or CFI. These change the exploitability of the stack overflow and the usefulness of the leaked pointer.
- **Allocator.** It asked whether the binary uses glibc ptmalloc, musl, jemalloc or hardened_malloc, since use-after-free exploit primitives vary between them.

Any real target needs the code owner's authorization before the agent assesses it.